**I assumed Claude Security only works with GitHub. Half our code sits on a Git server we host ourselves, so are we out of luck?**

No, Claude Security isn't limited to GitHub. In this Enterprise beta, which scans codebases for security vulnerabilities, you can create a project from repositories hosted on GitHub.com, on GitHub Enterprise Server, or on other Git servers. Repositories on other Git servers are connected with an auth token, and that route includes self-hosted Git servers that are publicly accessible. So your own server qualifies if it's publicly accessible. It must also allow inbound traffic from the IPs on the Outbound IP addresses list so Claude Security can reach the code.